Joining a Zoom Video SDK session with a token is shown in a file named `session-join-pattern.md`, which appears in the `examples` folder of two mobile guides. One guide covers a wrapper with a helper/event architecture, which is the React Native Video SDK (`react-native/SKILL.md`). The other covers a wrapper with an event-driven architecture, the Flutter Video SDK (`flutter/SKILL.md`). These descriptions come from `build-zoom-video-sdk-app`, the Video SDK skill of the Zoom plugin in the anthropics/knowledge-work-plugins repository.